What a contracts team believes its playbook to be can differ from what it has actually signed, so Anthropic's commercial-legal plugin draws on both an interview and seed documents (recent signed agreements) and tells Claude not to skip the latter. The resulting practice profile is meant to be changed by people in a text editor, which is why it takes the form of prose with occasional tables and not YAML. Both rules appear among the failure modes in the `cold-start-interview` skill of the claude-for-legal repository.